**Can I assume every item in `content` is a tool call when Claude is working on a desktop?**

No. A Messages API response that uses `computer_toolset_20260801` can hold a `text` block and several `tool_use` blocks together. Partway through a task to save a cat picture, the `content` from `claude-opus-5-6` might be:

```json
[
  {"type": "text", "text": "I'll open the web browser to find a picture of a cat."},
  {"type": "tool_use", "id": "toolu_01WkoTUvSHDzTBu2xnGk8Ep8", "name": "left_click",
   "toolset_name": "computer", "input": {"coordinate": [512, 742]}},
  {"type": "tool_use", "id": "toolu_017nJn3RgSCkTMwuZDb4uUov", "name": "screenshot",
   "toolset_name": "computer", "input": {}}
]
```

Filter on `type`, then run every `tool_use` block in order. Each block names a member tool, meaning one action from the toolset, and is marked `"toolset_name": "computer"`. Here the click carries its coordinates, and the screenshot call has an empty `input`.